# Rollout schedule: a one-week trial of Claude Opus 5.5 for a Claude Opus 5 service

**Monday: prerequisites.** Check whether Claude Opus 5.5 has data retention requirements, then work through its migration guide. Swapping the model ID and nothing else can produce errors.

**Tuesday: prompts.** Audit the existing prompts against Opus 5.5.

**Wednesday and Thursday: effort sweep.** Effort is the parameter that governs thinking, tool calling, and self-verification. The default drops from `high` on Opus 5 to `medium` on Opus 5.5, and the amount of thinking at a given level can also differ between models. Pick a sample of production traffic and run it at two or three levels. Give every level a separate session, because changing top-level effort mid-session invalidates the prompt cache and skews the measured cost. Save the curve: any later design that adds a second model must beat it.

**Friday: decision.** Compare score and cost per completed task with Opus 5.

**What to expect.** On Anthropic's SWE-bench Pro subset, with each model at its default effort, the share of tasks solved went from 91.9% to 92.8%, about the same. Cost per solved task fell 78%, and about 69% when computed at Opus 5's prices. Since the older model already solved most of those tasks, the cost of each attempt decided the saving.

**What not to assume.** The SWE-bench Pro subset, like Terminal-Bench 3, has an agent work alone on one written task while tests check the result. The size of a saving depends on the work, and for this upgrade it is 40% on typical workloads. A service that looks unlike that benchmark setup should rely on Friday's own measurement.